**Adaptive thinking changes the output budget of migrated requests**

Adaptive thinking runs on Claude Sonnet 5 for any Claude API request that has no `thinking` field, whereas Claude Sonnet 4.6 ran such requests without thinking. Since `max_tokens` is a hard limit covering thinking and response text together, a value chosen for a non-thinking Sonnet 4.6 workload deserves another look. For workloads that had thinking off on Sonnet 4.6, the suggested experiment on Sonnet 5 is thinking on with lower effort levels.